**Two sending modes for a compacting conversation with async tools**

Consider a Messages API conversation that combines three features: a message thread (beta, header `message-threads-2026-08-12`), which stores history on the server; async tools, whose calls can stay running across turns; and the `compact_20260112` edit, which compacts at a token threshold and produces `compaction` blocks. A thread permits that edit in a single form, given in the Claude Platform guide "Compaction at a token threshold". The client for such a conversation can be specified as two modes with one transition each way.

**Mode A, threaded.** Continue requests send only new messages.

**A to B.** Triggered when a `compaction` block arrives and some async call is still running at it.

**Mode B, unthreaded.** Every request sends the full conversation and has no `thread` field. The `compact_20260112` edit stays on the request. The messages that came before the block are kept, and the block is passed back after them.

**B to A.** Allowed only at a later `compaction` block that passes both checks:

| Block has a summary | Call running at the block | Action |
|---|---|---|
| yes | no | Start a new thread from that block alone |
| yes | yes | Stay in mode B |
| no | no | Stay in mode B |
| no | yes | Stay in mode B |

An async call finishing is not enough to return to mode A, because the return needs a qualifying block. Re-entry happens through a create request, `"thread": {"type": "create"}`, and that request must declare the async tools' wait tool, since the continue requests after it can't send `tools`.